Anthropic's clinical-trial-protocol skill, in the anthropics/life-sciences repository, includes data-protection provisions that assign each participant a unique subject identification number. The study database holds no names, addresses, dates of birth (only age) or medical record numbers. Electronic data are stored on password-protected, encrypted servers and physical records in locked filing cabinets. The site master log linking subject IDs to identities is kept separately in a locked location. Routine data go to the sponsor by encrypted transmission and contain no Protected Health Information (PHI).